Marek's Claude Code plugin has grown to dozens of test cases. Before each commit he wants only the quick ones, and on some days only those about changelogs, yet he keeps running everything.

Two filters on `claude plugin eval` (Claude Code v2.1.269 or later) narrow the run. `--case <glob>` matches against case names, and `--tag <tag>` keeps the cases that carry any of the given tags. A case gets tags from a line such as `tags: [smoke]` in its `case.yaml`.

```bash
claude plugin eval . --case "changelog-*"
claude plugin eval . --tag smoke release
```

The second command keeps a case tagged `smoke`, `release`, or both, since one matching tag is enough. Marek writes the target (`.`) before `--tag`, because `--tag` takes a list and would read a later target as another tag.